Every step of building and shipping software, from generating ideas and locating bugs to alerts about logs and systems, writing and reviewing code, and watching how it performs in production, is ground that Ramp tried to cover with agent systems. The company also applied a security angle, looking for bugs and other issues. That account came from Ramp CTO Rahul Sengottuvelu, who told Claude Code creator Boris Cherny of Anthropic during Office Hours that agents had been implemented across nearly the whole business, with engineering getting particular emphasis.